Last week Kenji, a web developer, set up his page on Claude with a handle and bio and left it hidden. Now that it looks finished, he wants prospective clients to be able to open it.

A Claude profile starts private unless its owner chooses to make it public. If public profiles are available for the account, the steps are:

1. Click your initials or name in the lower left corner.
2. Click "Profile."
3. Select "Private" or "Public."
4. Turn Public profile on or off.

Kenji also belongs to a Team organization. Members of Team or Enterprise organizations who don't see "Private" or "Public" click the globe icon first, or switch to their personal account. Profiles are in beta on Ultra plans. Going public requires a Pro, Max, or Ultra plan and isn't available in all regions, and without one of those plans the option may be missing.